**`"type": "custom"` tool definition (Python)**

An entry with `"type": "custom"` in an agent's `tools` list defines a custom tool, one that your application runs, in Claude Managed Agents (beta). Its other fields are `name`, `description`, and `input_schema`. The Python SDK call below creates an agent on `claude-opus-5-6` with a single custom tool, `get_weather`, and no built-in tools.

```python
agent = client.beta.agents.create(
    name="Weather Agent",
    model="claude-opus-5-6",
    tools=[
        {
            "type": "custom",
            "name": "get_weather",
            "description": "Get current weather for a location",
            "input_schema": {
                "type": "object",
                "properties": {
                    "location": {"type": "string", "description": "City name"},
                },
                "required": ["location"],
            },
        },
    ],
)
```